`global.anthropic.claude-sonnet-5-6` identifies Claude Sonnet 5.6 on Amazon Bedrock. It belongs to the `bedrock-runtime` endpoint, which serves the `InvokeModel` and `Converse` APIs. This form differs from the ID on the Claude API and on Claude Platform on AWS, where the same model is called `claude-sonnet-5-6` without the `global.anthropic.` part in front.